**I upgraded to Claude Max last week, so API access is included now, right? I'd like to start using the Console without another bill.**

It isn't included. Use of the Claude API and Console is paid for separately from a Claude subscription, and Max is no exception. The rule applies to each of these paid plans: Pro, Max, Team, and Enterprise. Switching from one of them to another therefore won't remove the separate charge.

Think of the Claude Console / API as its own interface for reaching Claude, distinct from Chat at claude.ai, Claude Desktop, Claude for iOS, and Claude for Android. Before you start working in the Console, plan for that cost on top of what you pay for Max.